# Runbook: collecting named custodians' chats with the Compliance API

**Scope.** The content endpoints of the Compliance API, available to Claude Enterprise organizations, serve eDiscovery (electronic discovery) exports, data loss prevention (DLP) enforcement and account-deletion responses. They expose claude.ai chats, file uploads, projects and project attachments. Transcripts of sessions in apps such as Cowork and Claude Code are retrieved separately through session transcript retrieval, so this runbook does not collect them. It handles a legal hold on named custodians.

**Step 1: resolve IDs.** Look up each custodian with List organization users. The IDs are a prerequisite only for filtering the chat list by user. Organization-wide listing needs none, and the other endpoints take resource IDs directly.

**Step 2: list their chats.** Send between 1 and 10 `user_ids[]` values per request.

```bash
curl --fail-with-body -sS -G \
  "https://api.anthropic.com/v1/compliance/apps/chats" \
  -H "x-api-key: $ANTHROPIC_COMPLIANCE_ACCESS_KEY" \
  -H "anthropic-version: 2026-10-21" \
  --data-urlencode "user_ids[]=user_01WxYzAbCdEfGhJkMnPqRsTu" \
  --data-urlencode "created_at.gte=2025-06-01T00:00:00Z" \
  --data-urlencode "limit=100"
```

The sort order here is fixed at `created_at`, and adding `order_by=updated_at` produces a 400 error. Both `after_id` and `before_id` work. If the collection must be narrowed to certain projects, add `project_ids[]`, a filter that exists only on user-filtered requests.

**Step 3: keep the set current.** Do not add an `updated_at.*` bound to the request above. Any such bound combined with `user_ids[]` is deprecated and is rejected with a 400 error after September 22, 2026. For changes by update time, run the organization-wide list with `order_by=updated_at` and no `user_ids[]`, then keep the entries that belong to the custodians. Reserve the Step 2 request for exports ordered by creation time.